Deciding how many self-hosted workers to run, or when to raise a backlog alert, depends on how many items no worker has claimed yet. Claude Managed Agents (beta) reports that number in an environment's work queue statistics, which Python code reads with `client.beta.environments.work.stats()`. The count of items still waiting to be claimed is the `depth` field, named `Depth` in C# and Go.